The bash tool in Anthropic's Python orchestration mode example for the Claude API has no sandbox. The example is a multiagent loop on `claude-opus-5-6` that executes `bash_20250124` tool calls locally through a function named `run_bash`. Every command the model requests runs with the permissions of the process that launched the example. The function's docstring states the limitation:

```python
def run_bash(command: str) -> tuple[str, bool]:
    """Run a shell command and return (output, is_error). No sandbox: example code only."""
```